The Customer Support plugin from Anthropic's knowledge-work-plugins repository is described in its README as turning Claude into a customer support co-pilot. It has five slash commands. `/triage` handles incoming tickets, `/research` looks into a customer question, `/draft-response` writes a customer-facing reply, `/escalate` packages an escalation, and `/kb-article` drafts a knowledge base article from a resolved issue.